The drain loop, which reads a Claude Managed Agents (beta) event stream until the session has stopped working, needs no new exit logic for outcomes (rubric-graded goals sent as `user.define_outcome`). It keeps the check used for sessions without them:

```javascript
event.type === 'session.status_idle' && event.stop_reason?.type !== 'requires_action'
```

The first half waits for the session to report idle. The second half keeps the loop alive when the idle state means the session is waiting on the client.